`customHeadersHelper` is a Claude Code setting that runs a command you supply to generate HTTP headers. It is meant for a gateway that requires a short-lived token in an extra header. The command has to print a JSON object whose values are strings:

```json
{"X-Workspace-Token": "abc123"}
```

The key needs Claude Code v2.1.341 or later. A session that gets its provider from Claude Desktop's configuration or from the Enterprise Admin Console ignores it.